**Q: So if our AI policy simply doesn't mention a practice but doesn't contradict it either, the ai-governance-legal monitor marks that "ADVISABLE"?**

Right, that is the definition. The `policy-monitor` skill in the ai-governance-legal plugin (anthropics/claude-for-legal) classifies a gap as an ADVISABLE update when the AI policy is silent but not in conflict. It describes such a practice as defensible without updating the policy, but cleaner with the update. The skill treats an ADVISABLE update as important when the practice affects external parties or creates a reasonable expectation.

One boundary matters: where an approved use case has no policy coverage and affects external parties, the skill's definition of a REQUIRED update applies, because not updating creates a material misrepresentation.